Scheduling a meeting, ordering the proposals a group works on, and triaging or closing a SEP that falls within the group's scope need neither group consensus nor Core Maintainer approval in the sample authority table for MCP Working Groups. Of those three decisions, only SEP triage and closure carries an extra condition, a documented rationale. The authority level listed for them is WG Leads, acting autonomously, in the example that SEP-2149, the Model Context Protocol group governance proposal created on 2025-01-15 and now Final, gives for a charter's "Authority & Decision Rights" section.